**Automatic Context Compaction in the Anthropic Python SDK**

An agent that works through a long task accumulates history. Tool-heavy workflows and long conversations use up the token context window quickly, so long-running agentic tasks often exceed context limits. Managing context also helps avoid performance degradation and context rot.

Automatic context compaction is one way to manage it. The Claude Cookbook recipe "Automatic context compaction," published on November 24, 2025, describes it as a feature of the Anthropic Python SDK that compresses conversation history when token usage passes a configurable threshold. A task that is compacted this way can continue beyond the typical 200k token context limit.

The feature is provided by the `compaction_control` parameter, which is meant for agentic workflows with tool use, where the conversation can grow very large as the agent iterates on a complex task. It works as a five-part cycle:

1. Token usage is monitored on each turn of the conversation.
2. When the threshold is exceeded, a summary prompt is injected as a user turn.
3. The model generates a summary wrapped in `<summary></summary>` tags.
4. The conversation history is cleared, and the conversation resumes with only the summary.
5. The task continues with this compressed context.

The third step is easy to misread. The `<summary></summary>` tags are not parsed. Their purpose is to help guide the model as it writes the summary.

The fourth step defines what the agent has afterward. Earlier messages and tool results are no longer in the history, and the summary is the context from which the agent carries on.